**Briefing: the account gap analysis in the TRES Finance ERP rule skill**

The tres-erp-rule-suggestions skill, part of the TRES Finance plugin for Claude Code, places an account gap analysis at Step 2.5. In this step Claude is told to compare the accounts in the organization's chart of accounts (CoA) with what the rule engine needs, and to flag missing accounts before designing any rules.

According to the skill, every organization needs at least these accounts:

- **Inventory accounts**, per asset in by_asset cost basis mode or per wallet in by_wallet mode
- **A gain account** of type INCOME or OTHER_INCOME
- **A loss account** of type EXPENSE or OTHER_EXPENSE
- **A fee account** of type EXPENSE, for gas/network fees
- **Income accounts and expense accounts**, based on the transaction tags present
- **A clearing account** of type ASSET, if clearing tags such as SWAP or BRIDGE exist

Two situations call for a conversation. Where the only inventory account is a generic "Inventory Asset", Claude should recommend per-asset or per-wallet accounts for significant assets or wallets. Some organizations prefer a single combined Realized Gain/Loss account, so Claude should ask about that.

The user creates the missing accounts. Claude lists them with recommended account types and asks the user to add them manually in the ERP, for example NetSuite. The user then refreshes the chart of accounts in Tres, and Claude re-fetches it through the tres-finance MCP server:

```graphql
query {
  integrationAccount(isDeleted: false, limit: 500) {
    totalCount
    results { name value type }
  }
}
```

Rule design begins only after the CoA has all needed accounts.